At a bike-share company, a new hire working on the Go service that answers rider complaints spends a morning hunting for a way to attach a custom header to SDK requests, because an experimental Claude feature needs one.

No manual header is needed. The Claude client SDKs accept beta names, the strings that turn on experimental features, as an ordinary request parameter, and the SDK then sends the `anthropic-beta` header itself. In Go the field is `Betas`, set on a call made through the `client.Beta` namespace:

```go
Betas: []anthropic.AnthropicBeta{"feature1", "feature2"}
```

Here `feature1` and `feature2` stand for exact names from each feature's documentation. C# also capitalizes it as `Betas`. Java adds a name with `.addBeta()`, Rust adds one with `.add_beta()`, and the remaining SDKs, Python among them, call the parameter `betas`.